Dara runs a nightly script that asks an agent to reconcile invoices. One night a run went wrong and the script crashed with an unhandled error before it logged anything useful. Her script uses the TypeScript Claude Agent SDK, where a single-shot `query()` call first yields an error result and then throws. The cure is to put the message loop inside try/catch:

```typescript
import { query } from "@anthropic-ai/claude-agent-sdk";

try {
  for await (const message of query({ prompt: "Reconcile today's invoices" })) {
    if (message.type === "result" && message.subtype === "success") {
      console.log(message.result);
    }
  }
} catch (error) {
  console.log(`Session ended with an error: ${error}`);
}
```

The Python SDK behaves the same way: a single-shot `query()` raises once it has yielded the error result, so Python code wraps its `async for` loop in try/except.